**A customer writes about a failed payment, a late order and an install error all at once. Won't Claude just pick the most important one by itself?**

Don't count on it. When customers present multiple issues in a single interaction, Claude might have difficulty identifying the primary concern, so design your `claude-haiku-5-5` ticket classifier for that case. Clarify the prioritization of intents in the prompt you send to the Claude API, where an intent is the category of what the customer wants. You might state, for example, that Payment Processing ranks above Order Status and Order Status above Software Installation, if that order suits your business. With priorities spelled out, Claude can better rank the intents it extracts and identify the primary concern.